`mail.recipients` lists the addresses that get every alert from a self-hosted Claude Managed Agents server. It is a required email setting, and its environment variable is `CMA_MAIL__RECIPIENTS`. Write each entry as an address with no display name. In the settings file it takes the form of a list:

```yaml
mail:
  host: smtp.example.com
  from: cma-server@example.com
  recipients:
    - alerts@example.com
```